Adaptive thinking cannot be requested directly in the Claude API's OpenAI SDK compatibility layer: a `thinking` value of `{"type": "adaptive"}` returns a 400 error. The layer reaches adaptive thinking by another route. For models that reject `enabled` in the native Claude API, it converts a `thinking` type of `enabled` to adaptive thinking. On those models, `budget_tokens` is required in the `enabled` object, although it has no effect.